# Recipe: sandboxes on a GKE cluster with NodeLocal DNSCache

This recipe installs the sandboxes chart of self-hosted Claude Managed Agents, which runs a dispatcher and one sandbox pod per session in the namespace `cma`. It assumes the server chart is already installed.

**1. Get the upstream DNS address.** It is the clusterIP of the `kube-dns-upstream` Service:

```bash
kubectl -n kube-system get svc kube-dns-upstream -o jsonpath='{.spec.clusterIP}'
```

**2. Write `cma-values.yaml`,** substituting your registry, version and addresses:

```yaml
platform: gke
release: 1.2.3
image:
  registry: us-docker.pkg.dev/my-project/cma
gke: {dns: nodeLocalCache, kubeDnsUpstreamIP: <address>}
egress:
  mode: publicInternet
  clusterCIDRs:
    - 203.0.113.10/32   # the cluster's API endpoint
  cmaServer:
    pods:
      namespace: cma-server
      matchLabels:
        anthropic.com/role: server
    port: 8400
```

The `egress.cmaServer` block is what gives sandboxes a path to your servers. The `release` line comes from `cma-server-values.yaml`; leave it out and this chart, like the server's, will refuse a later `helm upgrade`.

**3. Reconsider the mode before installing.** `publicInternet` gives sandboxes your servers, the dispatcher, a DNS server and the public internet, so sandbox code can transmit whatever it can read. Keep it only if commands need the whole internet and your agents handle neither sensitive data nor untrusted content. If they handle either, choose a narrower mode now.

**4. Install.**

```bash
helm install cma kubernetes/chart --namespace cma -f cma-values.yaml --wait
```

**Variation.** A cluster on Cloud DNS for GKE, which Autopilot clusters use, takes `gke: {dns: cloudDns}` instead, and step 1 is unnecessary.